**Decision guide: choosing a spreadsheet skill in Earnings Reviewer**

The Earnings Reviewer plugin in the Claude marketplace lists six skills, namely audit-xls, earnings-analysis, earnings-preview, model-update, morning-note and xlsx-author, and it lists a component called earnings-reviewer in a separate group. This guide covers three of the skills: model-update, audit-xls and xlsx-author.

**Has new information arrived that the financial model should reflect?** Choose model-update. It takes in data such as quarterly earnings, management guidance, macro changes or revised assumptions. From that data it adjusts estimates and recalculates valuation, and it flags any changes that are material.

**Is the concern whether the spreadsheet is correct?** Choose audit-xls, which examines formula accuracy, errors and common mistakes. The next decision is scope, and there are three options:

1. A selected range, when only some cells are in question.
2. A single sheet.
3. The entire model.

The skill also covers financial-model integrity checks. One example is BS balance, a test of whether the balance sheet balances.

**Is the work running in a managed-agent session with no Office app open?** Choose xlsx-author. This skill works headless, which means that it produces a .xlsx file on disk and does not drive a live Excel workbook.

The three questions address separate needs. The model-update skill changes a model's estimates and valuation, audit-xls inspects a spreadsheet for faults, and xlsx-author supplies a way to output a file when no Office app is open in the session.